Two things happened after a fitness wearable company removed a departing engineer from its Claude Console organization. The coaching-tips service, which used a key he had made in the production workspace, carried on untouched. A shared build machine running Claude Code with another of his keys started failing. The team suspected a bug.

Both outcomes are the expected Claude Platform behavior. Workspace API keys continue to work after a user is removed from the organization. The Claude Code workspace is the exception: every key there is bound to the member who created it and stops working when that member is removed.

The build machine needs a replacement key, created in the Claude Console, since the Admin API cannot create keys. The production key remains valid even though its creator is gone. If the team wants to retire it, the Admin API can change the status of that existing key.